**Counting records by organization, not by team**

Four teams at a customer might need one record or four. If they all work in a single Claude organization, one serves them all; if each has its own organization, four are needed. Within one app, links run one-to-one in both directions between organizations and these records. Having a record per person, or reselling API access, changes what to create. The records are user profiles in Linked billing, the Claude API beta that bills customers' organizations.